A project in Claude Cowork can be created from a working folder, the folder on your machine where Claude reads design material and writes the assembled spec. Creating one keeps your spec template, instructions and memory attached. The step is meant for people who write design specs regularly, and it builds on the folder that already holds files such as Slack exports, meeting notes and screenshots.